**Is a Claude stream in C# buffered after the first read?**

*I've always assumed that once I've enumerated a stream, a second enumeration replays events from memory. My plan: one `await foreach` for logging, then `.Aggregate()` for the result.*

That assumption is wrong for the Claude API C# SDK. Each pass over a stream from `client.Messages.CreateStreaming(parameters)` sends a new request. The logging loop is one pass and `.Aggregate()`, which returns the finished `Message`, is another, so your plan makes two requests.

To log events and keep the result from a single request, collect the events while you read them:

```csharp
var aggregator = new MessageContentAggregator();
await foreach (RawMessageStreamEvent streamEvent in client.Messages.CreateStreaming(parameters).CollectAsync(aggregator))
{
    // log streamEvent
}
Message message = aggregator.Message();
```